**Session creation is rejected as soon as I add a memory store. Claude Managed Agents, self-hosted environment, Claude Platform on AWS. Bug?**

That rejection is expected. On Claude Platform on AWS, a session that runs on a self-hosted environment cannot attach memory stores, and a session that includes one is rejected at creation.

You have two ways forward on this platform. Run the session on a cloud environment, where memory stores attach as usual, or keep the self-hosted environment and create the session without a memory store.

The restriction is a difference from first-party Claude Managed Agents, where sessions on cloud environments and sessions on self-hosted environments can both attach memory stores. A configuration copied from a first-party setup can therefore fail here even though it was valid there.